**Total beginner here. I started a Claude Managed Agents session from code and would love to see what the agent is doing as it works. Is there a page for that?**

There is: a session, meaning one run of your agent, can be watched live in Console. The URL follows this pattern:

```
https://platform.claude.com/workspaces/default/agents/sessions/{session.id}
```

Fill in the ID of the session that `sessions.create()` returned, and swap `default` for your own workspace slug. A handy habit is to print the link right after creating the session. In Python, with the result stored in `session`:

```python
print(f"https://platform.claude.com/workspaces/default/agents/sessions/{session.id}")
```